**The `1/sqrt(n·reps)` estimate**

`1/sqrt(n·reps)` approximates the half-width of the 95% confidence interval for a binary pass-rate eval of a Claude-powered app. Here `n` is the number of test cases and `reps` is how many times each prompt is run. With 25 test cases at 2 reps the result is about ±14 points, and with 50 cases at 2 reps it is about ±10. Since the two values are multiplied, test-set size and reps act as two knobs on the same dial.